**Q: Say something breaks in the middle of generating my protocol, maybe during Step 3. Am I right that the clinical-trial-protocol-skill asks me what to do and doesn't just plow ahead?**

Yes, that's correct. When a step fails in the full workflow of the clinical-trial-protocol-skill, part of the anthropics/life-sciences repository, the skill directs Claude to ask you whether to retry or exit. It also directs Claude to save the current state so the workflow can be resumed. The prompt shown is "Retry step? (Yes/No)": answering Yes re-runs the step, while No saves the state and exits. If you leave after a Step 3 failure, restarting the skill later lets it continue from the next incomplete step.